The process-letter skill in the Investment Banking plugin of Anthropic's anthropics/financial-services repository gives a management meeting invitation six parts. Logistics states the date, time, location (or video link) and duration. Attendees says who from the company will present and who from the buyer should attend. The agenda and ground rules follow. Materials lists what will be distributed, such as the presentation deck and data room access. Follow-up describes the process for submitting additional questions after the meeting.